**Worked example: preparing a feature branch with ultrareview in Claude Code**

Priya has finished a checkout feature on a branch cut from `develop`. She is signed in to Claude Code with her claude.ai account and runs v2.1.227 or later.

She begins with cleanup by typing `/simplify`. That command reviews for cleanup only, and it applies its own fixes.

For bugs she wants ultrareview, the deeper version of `/code-review` that runs in the cloud. Left alone, it would compare her branch with the repository's default branch, `main`. Her work merges into `develop`, so she passes that branch name as the base. She adds `--fix` too, placing the target after the flag:

```text
/code-review ultra --fix develop
```

The review runs in the cloud. Once the findings return to her session, Claude is asked to apply them to her working tree, and she looks over the edits.

To confirm that checkout still functions after those edits, she types `/verify`, which runs the app to check that the change works.

She then opens pull request 1234 on `github.com` and wants her teammates to see a review of it:

```text
/code-review ultra --post 1234
```

With a `github.com` pull request as the target, Claude can post the completed findings to the PR as a comment from Priya's GitHub account. The `--post` flag preselects posting in the launch dialog. Both the posting and the flag need Claude Code v2.1.227 or later.